**How do I get a drag-and-drop in Claude's browser toolset? Can I drag from one element ref to another?**

The browser toolset in the Claude Messages API has a `left_click_drag` tool for dragging, but it does not take element references. Its input type, `BrowserLeftClickDragInput`, presses at `from`, drags to `target`, and then releases. Both of those fields must be coordinate targets (`BrowserCoordinateTarget`), meaning points in the browser viewport given as pixel values. A reference such as "ref_7" from a prior `read_page` or `find` result is not valid at either end. An input looks like this:

```json
{
  "from": {"type": "coordinate", "x": 120, "y": 300},
  "target": {"type": "coordinate", "x": 480, "y": 300}
}
```